The BioRender connector gives Claude access to BioRender's scientific templates. The collection includes professionally designed figure templates for meetings, presentations, research posters, grant applications, publications, patient material and internal workflows, among other uses. It also includes visual assets that medical illustrators curate and that are updated regularly. Anyone with an active BioRender account can search these templates through Claude after authenticating, and the search is free on all BioRender plans.